**The `model` override is a full replacement**

The `model` override, supplied when a Claude Managed Agents session is created, substitutes a new `model` object for the agent's own, for that session only. It replaces the object in full and merges nothing. An `effort` stored on the agent is therefore not inherited, and an override with no `effort` key runs at the default effort level of the model that it names.

Agent's `model`:

```json
{"id": "claude-opus-5-6", "effort": "high"}
```

Override that drops the agent's `effort`:

```json
{"id": "claude-opus-5-5"}
```